**Public HTTPS URL for an MCP server**

A public HTTPS URL is the address that makes an MCP server usable on claude.ai, in the Claude desktop and mobile apps, and in Cowork. The work has two parts: the developer hosts the server at that URL, and people add the URL as a connector, the name under which Claude users see an MCP server. Hosting is needed because Claude makes these connections from Anthropic's infrastructure over the internet. A server that has no sign-in needs authentication added before real users connect.